**Will Claude jump into conversations uninvited in a Slack channel that has guests? How do I stop it?**

It may. Each Claude Tag channel has a **Respond automatically** setting, on by default, and under the **Channel only** guest setting (effective with the **New** Claude Tag version) it behaves the same while a guest is present. With it on, workspace members' messages reach Claude even without a mention, and Claude may choose to reply to some.

Guests are handled differently. Outside threads Claude is part of, a guest's message that doesn't mention Claude counts only as context, not as a request.

To limit Claude to @-mentions and threads it's already part of, switch **Respond automatically** off for that channel.